**Code review: a Java method that wants the last message**

A pull request uses the tool runner (beta) in Anthropic's Java SDK, the helper that runs the tools Claude calls and sends back their results. The author ported the logic from a Python service and left a question: which Java method corresponds to Python's `runner.until_done()`, the call that returns the final message directly?

**Reviewer:** There isn't one. `BetaToolRunner` offers no `until_done()` shortcut. Let the iteration run out and hold on to the last message you saw. In this version, `getWeather` and `calculateSum` are the `BetaRunnableTool` objects already defined in the class:

```java
BetaToolRunner runner = client.beta()
    .messages()
    .toolRunner(MessageCreateParams.builder()
        .model(Model.CLAUDE_OPUS_5_6)
        .maxTokens(1024)
        .addUserMessage("What's the weather like in Paris? Also, what's 15 + 27?")
        .addTool(getWeather)
        .addTool(calculateSum)
        .build());

BetaMessage finalMessage = null;
for (BetaMessage message : runner) {
    finalMessage = message;
}
for (BetaContentBlock block : finalMessage.content()) {
    block.text().ifPresent(textBlock -> IO.println(textBlock.text()));
}
```

**Author:** Do I need to execute the tools inside that first loop?

**Reviewer:** No. The runner is an iterable of Claude's messages, and it checks for a tool request on every pass. If there is one, it runs the tool, delivers the result and yields what Claude says next. The loop body only has to remember the message.

**Author:** The Python service capped the loop with `max_iterations`.

**Reviewer:** Java spells that limit `.maxIterations()`. If anyone ports this further, Go calls it `MaxIterations`, while C# and PHP write `maxIterations`.